Mei is building a transcript viewer with expandable sections for each helper agent. When a helper runs in the foreground, the section lacks anything that it wrote or thought.

That omission is the default in the TypeScript Agent SDK. Without the `forwardSubagentText` option, Claude Code omits the text and thinking blocks of a subagent that runs in the foreground. The option defaults to `false`, and Mei turns it on in her `query()` call:

```typescript
import { query } from "@anthropic-ai/claude-agent-sdk";

for await (const message of query({
  prompt: "Audit the test suite",
  options: { forwardSubagentText: true },
})) {
  console.log(message);
}
```

With it enabled, subagent text and thinking blocks are forwarded as assistant and user messages that have `parent_tool_use_id` set. That field is there so consumers such as her viewer can render a nested transcript.